**Upfront tool loading in MCP hosts**

Upfront tool loading is the practice, in a Model Context Protocol (MCP) host application such as an agent, of placing every tool definition into the model's context window before any work starts. It breaks down as the host connects to more MCP servers and gains access to hundreds or thousands of tools. At that scale it wastes tokens, increases latency and degrades model performance. The problem grows worse when large intermediate results pass through the model between sequential tool calls.